An intern at an engineering consultancy cannot pick one of the Claude models that senior colleagues use, and on another model the top effort levels are out of reach. Systems administrator Noor wants to see which restrictions were recorded for the intern's role.

In the Claude Compliance API activity feed (`GET /v1/compliance/activities`), the `org_model_default_updated` activity has an optional `model_access` array. It lists the per-model access overrides for the principal, meaning the organization or role the setting applies to. Each entry has `api_name` (the model), `enabled` (whether members with this principal may select it) and an optional `max_effort_level` (the highest effort level members may select for that model, when capped). The array is absent when no overrides are configured, so Noor's Python code allows for a missing key:

```python
for entry in activity.get("model_access", []):
    print(entry["api_name"], entry["enabled"], entry.get("max_effort_level"))
```